# Timeline: A Claude Code Plugin Skill After It Is Written

The skill-development skill in Anthropic's plugin-dev plugin describes what happens to a skill once its `SKILL.md` file (the required instructions file) and its bundled resources (scripts, references and assets) are drafted.

**Review.** During Step 5, "Validate and Test", the author is advised to use the skill-reviewer agent by asking "Review my skill and check if it follows best practices". The agent examines description quality, content organization and progressive disclosure, which means a lean `SKILL.md` with the detail held in `references/`.

**Feedback.** After testing, users may request improvements. Often this comes right after they have used the skill, while they have fresh context of how it performed.

**Iteration.** Step 6, "Iterate", is a four-step workflow:

1. Use the skill on real tasks.
2. Notice struggles or inefficiencies.
3. Identify how `SKILL.md` or the bundled resources should be updated.
4. Implement the changes and test again.

**Typical changes.** Five improvements are named as common. The trigger phrases in the description can be strengthened, long sections can move from `SKILL.md` to `references/`, missing examples or scripts can be added, ambiguous instructions can be clarified, and edge case handling can be added.

**Delivery.** No packaging is needed. A plugin skill is not shipped as a separate ZIP file; it is distributed as part of its plugin, and installing the plugin is how users get it.